The owner of a bakery wants her weekly supplier order handled for her. She has used tools that stopped to ask "are you sure?" at every turn, and she says that if this one does the same she would rather do it herself.

The build-agent skill in Anthropic's Small Business plugin, which turns a recurring chore into a skill the owner can ask for by name, shares that concern. An approval gate is a point where the skill pauses for the owner's say-so, and Claude is told not to put one on every step, since "nine approvals is worse than doing it by hand." Gates belong on steps that send, spend, publish or delete, and on steps where the owner hesitated. For the bakery, placing the order would wait for her approval, while the rest of the steps would run without asking.